**Q: For the Twitter and Microsoft cookies tied to Anthropic's websites, what are the names, domains and lifespans?**

Both companies' cookies are third-party targeted marketing cookies, a category not necessary to deliver Anthropic's Services.

Twitter has six across two domains. On twitter.com, `guest_id`, `guest_id_ads`, `guest_id_marketing` and `personalization_id` each last 348 days. On t.co, `muc` and `muc_ads` each last 400 days.

Microsoft has four. Three of them apply to claude.ai and claude.com: `_uetsid` lasts 1 day, `_uetvid` lasts 390 days and `_uetmsclkid` lasts 90 days. The fourth, `MUID`, is on bing.com and lasts 390 days.